**Briefing: How Claude Is Told to Conduct the litigation-legal Setup Interview**

**Subject.** This briefing covers the conduct rules in `cold-start-interview`, the setup skill of the litigation-legal plugin in Anthropic's anthropics/claude-for-legal repository.

**What is at stake.** The interview produces the practice profile, a CLAUDE.md file that matter intakes, chronology builds, brief drafts and status rollups all read. The skill's stated aim is to fill in that frame a single time. Where it is absent, triage calls are weaker and the user starts from scratch on each task.

**Tone.** The skill's instruction is "socratic, not checklist." Some users have no articulated risk framework or reporting threshold, and the interview is often what forces them to articulate one. Claude is told not to rush past such a gap. It names the gap, then offers either to think the question through now or to leave a `[PLACEHOLDER]` marker to be filled later.

**Defaults and documents.** Claude offers default answers and captures freeform overrides when the user's practice differs. At each section it also asks for seed documents. That request is meant to be non-pushy, with a note that sharing documents sharpens every downstream skill.

**Reporting on connectors.** A rule about accuracy governs the integration probe. The ✓ mark is reserved for cases where an MCP tool call actually succeeded, while connectors that are configured but untested receive ⚪ and a one-line how-to for confirming them. Claude must never award ✓ from `.mcp.json` declarations alone, since users would then believe something is wired up when it isn't.